You have a local sales table and want Claude to process it with code. Upload it first with the Files API, which returns an object with an `id`. Include the code execution tool in the Messages API request, and point to the uploaded file from the user message through a content block of type `container_upload`. This Python SDK example does all three with `claude-opus-5-6`:

```python
from pathlib import Path
import anthropic

client = anthropic.Anthropic()
file_object = client.files.upload(file=Path("sales.csv"))

content = [
    {"type": "text", "text": "Compute total sales per month from this file"},
    {"type": "container_upload", "file_id": file_object.id},
]
response = client.messages.create(
    model="claude-opus-5-6",
    max_tokens=4096,
    messages=[{"role": "user", "content": content}],
    tools=[{"type": "code_execution_20250825", "name": "code_execution"}],
)
```